**Asking for code that passes tests already written**

To get an implementation that satisfies an existing test suite, the prompt can name the class to build, set passing the tests as the goal and state where to focus. Anthropic's example prompt does all three for an authentication system, with password hashing and JWT (JSON Web Token) management as the security focus:

```
claude-code --task "Implement the AuthSystem class to pass all the existing tests. Focus on security best practices for password hashing and JWT token management."
```

This command is the third step of the test-driven development walkthrough in the appendix of "Scaling agentic coding across your organization".